**I've got RTMS handshakes working for meetings. How is the signature built, and what changes when I add webinars and Video SDK sessions?**

The zoom-rtms skill in the partner-built Zoom Plugin gives the signature format for Zoom Realtime Media Streams (RTMS) as:

```
HMAC-SHA256(clientSecret, "clientId,meetingUuid,streamId")
```

Both handshakes need it, the one on the signaling WebSocket and the one on the media WebSocket. For Zoom Video SDK, put `session_id` where `meetingUuid` appears in that string. Webinars need no such substitution: they still use `meeting_uuid`, and the skill specifically warns that the field is not `webinar_uuid`. The signature generation part of the skill's Manual WebSocket guide (`examples/manual-websocket.md`) covers the topic.